Apply if the entry is missing from the Claude Console's Programs page, wait for Anthropic to confirm eligibility, then have an Organization Admin accept the terms on that page. That sequence has two platform exceptions: customers on Claude Models on Google Cloud (Google managed) go to their Anthropic account team, and customers on Amazon Bedrock go through AWS. Each path leads to the same Zero Data Retention beta, listed in the Console as **Enterprise Frontier Safeguards** (EFS).